# How to take part in an MCP Project Meeting

These steps follow the Model Context Protocol (MCP) Antitrust Policy, which took effect on September 29, 2025.

**1. Check whether the rules apply.** The policy covers MCP meetings, working groups, interest groups, and any other project forum where competitors may be present. Its conduct rules govern "Project Meetings", a term for project-related or sponsored meetings, conference calls, and other forums. The rules exist because actual or potential competitors who meet might improperly disclose or discuss information, or otherwise act in an anti-competitive manner.

**2. Keep to the agenda.** Participants must adhere to prepared agendas in all Project Meetings.

**3. Insist on minutes.** Minutes must be prepared and distributed to all participants, and they must accurately reflect what transpired. The duty to insist on this falls on participants.

**4. Take legal questions to your own lawyer.** Every antitrust question related to a Project Meeting goes to the participant's own counsel.

**5. Respond when a discussion goes wrong.** If a discussion appears to violate the policy or the antitrust laws, you have three duties:

- Protest against the discussion.
- Leave the meeting if the discussion continues.
- Insist that your protest be noted in the minutes.

The trigger is a discussion that appears to be a violation, so the duty to protest does not wait for proof.

**6. Contact the project if needed.** To reach the MCP project about a matter that the policy addresses, send an email to antitrust@modelcontextprotocol.io and reference "Antitrust Policy" in the subject line.